**I've used Claude Science with my own account. When I rate one of Claude's replies on claude.ai, only that single reply gets sent, right?**

No. Rating a reply in a chat on claude.ai or in Claude Desktop sends the entire current conversation to Anthropic, not just the reply you rated. Anthropic uses it for future improvements to its products and safety models. This applies if you've used Claude Science with your personal account and that account is on a Free, Pro, Max, or Ultra plan. It also applies if the account is in a Team or Enterprise organization whose admin has turned on the **Rate chats** setting. Before rating a reply, keep in mind that everything earlier in that chat goes along with it.